**A user's message in my support bot triggered a refusal. I assumed the server throws refused turns away, so I kept sending continue requests. Is that wrong?**

Yes. On a message thread (the Claude API beta that holds your conversation on the server so you send only new messages), the API might already hold the refused turn. A continue request has no way to take it back out. Once you see `stop_reason: "refusal"`, stop continuing and send a create request with `"thread": {"type": "create"}`, your `system` and `tools`, and a conversation in which the offending turn is dropped or reworded.

The SDK thread helper handles this itself: it discards the refused turn and opens a new thread on its next turn. This recovery doesn't apply when the refused response contains a `compaction` block.